**How much extra would I pay for Claude Fable 5.2 over Claude Opus 5.5 on a giant bug hunt, and do I get anything for it?**

On Anthropic's internal defect-search benchmark (130 planted defects in about 22 million tokens of Python, run on Claude Managed Agents), the premium was 1.5 to 2.8 times the cost, and it bought the highest scores measured. Running alone, Claude Fable 5.2 reached mean F1 0.866 at `low` effort for $357 USD per run, 0.877 at `medium` for $378 USD, and 0.909 at `high` for $563 USD. Each of those levels beat Claude Opus 5.5 alone at both `medium` and `high`. The Claude Fable 5.2 runs took place November 3 to 4, 2026, before the model's release.